**Q: Why is fast mode ranked dead last among the Claude Platform cost levers? Is something wrong with its answers?**

Its answers are fine: fast mode has no quality cost. It ranks last because the levers are ordered for cutting spend, and fast mode raises spend. Tokens bill at twice the standard prices, and what you get back is speed, up to 2.5x higher output tokens per second. Work through the levers that save money first, beginning with prompt caching, and treat fast mode as a purchase you make when output speed is worth double the token price. If you compute costs yourself from the Claude API response's `usage` object, apply the fast mode rates whenever `usage.speed` is `"fast"`.